The AWS account that a film studio used to sign up belongs to a small experiments team. A developer building an internal script-breakdown tool would rather put the new bucket in the production account.

Enterprise Frontier Safeguards (EFS, in beta) on Claude Platform on AWS supports this. EFS needs customer-owned storage, which is a bucket of your own, and that bucket can be created in an AWS account other than the sign-up one. In the Claude Console, the **Connect storage** dialog fills **AWS account ID** with the ID of the account where you signed up. Replace it with the production account's ID.

You add the bucket on the Data retention page with **Organization** selected at the top. Whichever account holds it, workspaces can use the bucket only after **Test setup** passes.